An architect presents floor plans to clients through a web portal, and Sofia, its developer, wants the layout to switch to a presentation view when someone begins showing their screen and switch back afterwards.

Two screen share events in the Zoom Video SDK for Web report this, with differently shaped payloads. `active-share-change` fires when someone starts or stops sharing and uses a `state` field of `'Active'` or `'Inactive'`. `peer-share-state-change` fires when a peer's share state changes and uses an `action` field of `'Start'` or `'Stop'`. Both include the `userId`.

```typescript
client.on('active-share-change', (payload: {
  state: 'Active' | 'Inactive';
  userId: number;
}) => {});

client.on('peer-share-state-change', (payload: {
  action: 'Start' | 'Stop';
  userId: number;
}) => {});
```

Sofia must read `state` in the first handler and `action` in the second.